Every Monday, the office manager of a wedding-planning software company copies token counts into a spreadsheet, checks who is still on the team, and adds a workspace by hand when a new product starts. The company's developer wants a script to take these chores over.

On Claude Platform, the script needs an Admin API key or token, a credential that lets a program manage an organization. What the program can do depends on which credential it holds. It can manage members, invites, and workspaces through the Admin API, read activity records through the Compliance API, or report usage and cost through the Usage and Cost Analytics API. For a Claude Console organization, the choices are a Console Admin API key or a token with the `org:admin` scope. A Claude Enterprise organization uses an Enterprise Admin API key. An Admin API key can't call Claude, so the product itself still needs a separate key.